Summary indexed documents is an advanced form of retrieval-augmented generation (RAG), the pattern in which relevant documents are retrieved and supplied to a language model so it can answer a query. It is meant for exploring a large collection of documents with Claude, for example a corpus of legal documents. Compared with traditional RAG methods, the approach offers two advantages: it provides a more efficient way of ranking documents for retrieval, and it uses less context. The summarization recipe in the Claude Cookbook includes a code-based example of the technique.